An agent that relies on Claude Mythos 5.2 or Mythos 5.1 for visible notes between tool calls has one AWS option that lists neither model. That option does offer the progress updates beta on two Sonnet models (5.6 and 5.5), two Opus models (5.6 and 5.5) and three Fable models (5.2, 5.1 and 5), seven in total. The platform with this Mythos-free list is Claude Platform on AWS.